Receiving transcription messages in a web app that embeds a Zoom meeting depends on having "save closed captions" enabled. With that setting on, an app built with the Zoom Meeting SDK for Web in its full-page Client View can register a handler through `ZoomMtg.inMeetingServiceListener`. The name of the event to listen for is `onReceiveTranscriptionMsg`.

```javascript
// Requires "save closed captions" enabled
ZoomMtg.inMeetingServiceListener('onReceiveTranscriptionMsg', (data) => {
  console.log(data);
});
```